Sending only white space has two different outcomes in the beta Claude Tag API for Claude Enterprise organizations. For a Slack channel or workspace it clears the instructions, but as new text for a Bundle it is refused with `400`. The two kinds are also read separately: checking a channel's or workspace's settings, or reading what applies in a channel, never shows a Bundle's instructions.